The policy-lookup skill in Anthropic's human-resources plugin gives Claude a five-step procedure for answering a policy question:

1. Search the knowledge base (placeholder `~~knowledge base`) for the relevant policy document.
2. Provide a clear, plain-language answer.
3. Quote the specific policy language.
4. Note any exceptions or special cases.
5. Point to who to contact for edge cases.